# Code review: a draft sub-agent for the Claude Agent SDK workshop library

A participant in Anthropic's Agent SDK workshop (`anthropics/agent-sdk-workshop`) submitted this Python entry for the shared library of sub-agents, the specialists to which the main agent delegates:

```python
"helper": AgentDefinition(
    description="You are a helpful translator and general assistant.",
    prompt="Use when text needs translating or anything else needs doing.",
    tools=[],
    model="opus",
),
```

All four fields that the workshop's entries set are present: `description`, `prompt`, `tools` and `model`. Three changes are needed.

**The two perspectives are swapped.** The `description` is read by the main agent, which uses it to decide when to delegate, so "Use when..." wording belongs there. The `prompt` is the sub-agent's own system prompt and should address the sub-agent with "You are a...".

**The role is too broad.** "Anything else" turns this into an assistant that does everything, which the workshop treats as just another main agent. Sub-agents do best with a single responsibility, such as researching or fact-checking, so this one should only translate.

**The model is larger than the job calls for.** The workshop's usual choice for sub-agents is `"haiku"`, on the grounds that it is fast and cheap. It reserves sonnet and opus for sub-agents that need heavy reasoning, and its own translator example uses `"haiku"`.

The revised entry is renamed to match its single role:

```python
"translator": AgentDefinition(
    description=(
        "Translates text between languages. Use when you need to "
        "present content in a different language than the source."
    ),
    prompt=(
        "You are a professional translator. You will receive text "
        "and a target language. Produce an accurate, natural-sounding "
        "translation."
    ),
    tools=[],
    model="haiku",
),
```